**Q: Can I flip a Claude conversation into a faster mode only for the turns where the user seems impatient?**

The feature you want is fast mode, but toggling it per turn has a price: switching speed mid-conversation misses the prompt cache. Choosing one speed for the whole conversation avoids that miss.

Fast mode lets you pay for speed on Claude Fable 5.2 or Claude Opus 5.5. Set this on the request:

```
speed: "fast"
```

You get up to 2.5x higher output tokens per second, and tokens are billed at twice the standard prices. The 2.5x figure is an upper bound on output rate, so budget for double token prices without assuming every response reaches the full speedup.